Priya manages a product launch, and the pricing discussion in her team's chat has run for three days. She scrolls through it before every meeting because nobody can say with confidence what the group settled on or who promised to do what.

Claude Cowork fits this job. Claude Academy describes a use case for it called "Thread to decision doc", listed at about 10 minutes. Claude takes a long chat thread or email chain and turns it into an entry in a decision log, a running file of the team's decisions. The entry records what was decided, who owns each next step, and what is still open. Priya adds connectors for her tools or drops an exported thread into a Decisions/ folder that Claude can access, then asks Claude to append the record to the log.